Before adding tools to a large catalog, decide how their names will start. If everything that touches GitHub begins with `github_` and everything that touches Slack begins with `slack_`, a single search by Claude picks out the whole set for that service. A prefix can stand for a resource instead of a service, provided it is applied consistently. After the prefix, choose wording that plainly describes the tool. This convention is called namespacing, and it is an optimization for the tool search tool on the Claude API.